**Q: `read_only_repo_count` is missing from some agent proxy profile update events. Can my parser default it to zero?**

Defaulting to zero would sometimes be wrong. In the Compliance API's `ccr_agent_proxy_profile_updated` activity (`GET /v1/compliance/activities`), `read_only_repo_count` in a `github_access_changes` entry is the total number of repositories the Claude Code agent proxy profile can read but not write to after the change. It is left out in two cases: when there were no read-only repositories before or after the change, and when the number is not known. A related field, `read_only_repo_ids_truncated`, shows whether `read_only_repo_ids_added` or `read_only_repo_ids_removed` was capped and omits some changed repositories. It is left out whenever `read_only_repo_count` is, so your parser should treat both fields as optional.